**`credential_already_exists` on an update**

`credential_already_exists` can be the response to a credential update in the Claude Tag API, which is in beta and limited to Claude Enterprise organizations. The status is `409`, and the cause is another credential in the Bundle with the same `allowed_hosts` and `path_prefixes`. After this refusal, the credential you tried to update keeps its old hosts and paths.